Three questions point to savings in a Claude agent once its model is chosen. Does it resend the same context? Prompt caching lowers that cost. Can some of its tasks wait? Those fit the Batch API, though Claude Managed Agents sessions are stateful and interactive and get no batch discount. Where do the tokens go? Tracking token consumption answers that, and usage tracking is available in the Claude Console.